A turn-scoped system message on the Claude API is a `role: "system"` entry with `clear_at: "next_user_message"` (beta `mid-conversation-system-clear-at-2026-08-21`). It renders for one turn. Afterwards it stays in the transcript in a cleared state, where it uses no input tokens yet still counts as part of the prefix. The message is not cache-eligible: a `cache_control` marker on it produces a 400, so the breakpoint belongs on the user turn just before it.

```json
{"role": "user", "content": [
  {"type": "text", "text": "...", "cache_control": {"type": "ephemeral"}}
]},
{"role": "system", "content": "Keep edits minimal.", "clear_at": "next_user_message"}
```